**Q: How does the attack-surface-analysis skill in Claude Security measure complexity? Which tool does it run?**

It runs no complexity tool. Step 5 of the early reachability audit, stage 2 of that skill in the Claude Security plugin for Claude Code, tells Claude to count by reading, using the text tools that the skill's SKILL.md allows. For each inventory item, Claude is to record sensitivity properties and complexity as numbers rather than adjectives: a path is "complexity 41 across 212 lines with 9 allocation sites", not "very complex". The skill also tells Claude to name how each measure was taken, and to record n/a where a measure does not fit the language or format instead of inventing a number.